**Comparison: dd-checklist and dd-meeting-prep in the Private Equity plugin for Claude**

Running due diligence is one of four jobs that the Private Equity plugin for Claude is listed for. The other three are screening deals, building investment committee (IC) memos and tracking portfolio performance. Two of the plugin's skills carry the prefix "dd", short for due diligence, the investigation of a target company before a deal. They address different parts of that investigation.

| | dd-checklist | dd-meeting-prep |
|---|---|---|
| Task | Generate and track comprehensive due diligence checklists | Prepare for due diligence meetings |
| Scope | All major workstreams | Management presentations, expert network calls, customer references and advisor sessions |
| Output | Checklists with request lists and status tracking | Targeted question lists, benchmarks to reference and red flags |

The dd-checklist skill deals with the diligence effort as a whole. It tailors each checklist to three things: the sector of the target company, the type of deal and the deal's complexity. Because the skill tracks status as well as generating the list, its role extends past the first draft.

The dd-meeting-prep skill deals with conversations. A user about to hear a management team present, to call an expert through a network, to speak with one of the target's customers or to sit down with advisors gets questions aimed at that session, benchmarks to refer to and red flags, meaning warning signs.

A deal team that needs to know what to request and where each item stands is served by dd-checklist, while one with a call on the calendar is served by dd-meeting-prep.